Amara, who runs a tutoring service, has just linked a messaging service to Claude and is looking at an empty chat box. She wants a quick, low-stakes way to confirm that it works before writing to any parents.

For the Bird plugin in the Claude marketplace, Bird's listing suggests this first request: "Send me a test email and tell me the moment it's delivered." The message goes to Amara herself, and it exercises two things Bird says the plugin does: sending real email and reporting a delivery timestamp or the exact failure reason.

Bird offers a second starter for people building an agent: "Claim yourself an email address and reply to whatever arrives." That request tries a different ability, in which, according to Bird, Claude claims a durable address for its agent in one call and answers the mail that comes in.